A nurse working night shifts keeps her checking balance in one app, her retirement fund in another, and her monthly budget in a notebook. She wants a single view of all of it, and she already uses Claude for everyday questions. Copilot Money addresses the first part: it is a personal finance app that tracks spending, budgets, investments, and net worth in one place. The link to Claude comes through a connector, an add-on that lets Claude read data from another service. Copilot Money is listed in the Claude marketplace at claude.com/marketplace/plugins/copilot-money, under the tagline "Your money, organized." To set it up, she opens that listing and selects "Add to Claude". The connector is currently read-only, so it can show her figures but cannot change her transactions, categories, or budgets.